**`IBOCreator::AssignUserToBO`**

`AssignUserToBO(userId, roomId)` is the Creator-role method in the Zoom Windows Meeting SDK for preassigning a user to a breakout room before the rooms start. Both arguments are IDs, not names. The Zoom plugin example in Anthropic's knowledge-work-plugins repository obtains them from `IBOData`, the read-only Data role: it matches `GetBOUserName(uid)` across `GetUnassignedUserList()` for the user, and `GetBOMeetingByID(rid)->GetBOName()` across `GetBOMeetingIDList()` for the room.

```cpp
IList<const zchar_t*>* unassignedUsers = data->GetUnassignedUserList();
const zchar_t* userId = nullptr;

for (int i = 0; i < unassignedUsers->GetCount(); i++) {
    const zchar_t* uid = unassignedUsers->GetItem(i);
    if (wcscmp(data->GetBOUserName(uid), userName) == 0) {
        userId = uid;
        break;
    }
}

// roomId is found the same way from data->GetBOMeetingIDList()
bool success = creator->AssignUserToBO(userId, roomId);
```